`apiKey`, `authToken`, `credentials`, `config` and `profile` are the credential options of the Claude API TypeScript SDK v1, and a client's credential is one of them. Two or more in `new Anthropic()`, or in one `withOptions()` call, throw a `TypeError`. Values of `null` and `undefined` are not counted.

```typescript
// v0: sent the API key and ignored `credentials`; v1: throws a TypeError
new Anthropic({ apiKey, credentials });

// v1
const client = new Anthropic({ credentials });
```